Two routes lead to a newer Claude API version, and the way the code makes requests picks between them. If an Anthropic SDK sends the requests, install the SDK release that first uses the new version, because an SDK is tied to the API version that was current when its major version came out. If the code speaks HTTP directly, as cURL does, set a header. For version `2026-10-21` that header reads `anthropic-version: 2026-10-21`. Neither route applies yet to Amazon Bedrock calls to Claude 4.6 or lower models.